When the code calling Claude lives inside an iOS or macOS app, the requests come from the device itself. An app in that position can reach two parts of the Claude API, Messages and token counting, confined to a single workspace, by authenticating with App Attest. For a Claude Console organization building on either Apple platform, App Attest is the method to choose.